**Prompting Claude Sonnet 5.5 to reason before a tool call**

To see reasoning ahead of a tool call, tie a decision to the tool's output. This Messages API user message, sent with a weather tool, gets Claude Sonnet 5.5 to think first:

```python
user_message = {
    "role": "user",
    "content": "I'm hosting an outdoor dinner in Paris this evening and deciding whether to move it indoors. Work out what you need to check, use the tool, then give me a recommendation with your reasoning.",
}
```

A plain lookup like "what's the weather in Paris?" usually triggers the tool immediately with no thinking. Both outcomes occur under adaptive thinking, enabled by `thinking={"type": "adaptive"}`.